`test-fixtures/corpus/threads/INC-2007.md` is a file in the anthropics/oncall-kit GitHub repository, and its header marks it as a fictional test fixture. It holds a sample incident thread dated 2026-06-06 that opens when a `ci-flaky-test` alert fires. An invented on-call engineer, Priya Shah, first compares the failure rate by pipeline over 6 hours with the previous day:

```
sum(ci.test.failures) by (pipeline)
```

The engineer then checks the releases feed and merges to `ci/` paths in the last 2 hours, reads one full failure log, names a root cause, applies a fix and resolves the incident after metrics return to baseline.